**In what order do I set up an S3 bucket for EFS through the Claude Console?**

*I'm writing the ticket for our infrastructure team. We want Enterprise Frontier Safeguards data in our own S3 bucket, without scripting anything. What are the stages?*

For customer-owned storage in Enterprise Frontier Safeguards (EFS, beta), the cloud resources come first and the Claude Console connection comes last. On Amazon S3 there are four steps:

1. Change your cloud organization's policies so that select external accounts are allowed access.
2. Create the bucket along with its encryption key.
3. Create the roles through which Anthropic gets access to the bucket.
4. Connect the bucket in the Claude Console and test the setup.

After that test passes, the bucket is ready to be used in a workspace, where it holds that workspace's Sealed Safety Data.